**Picking a model for a trial run through the OpenAI SDK**

*Before I point my OpenAI Python client at Anthropic, is there an allowlist I should check? I want to try `claude-haiku-5-5` first and something bigger later.*

There is no shortlist to check, because Anthropic's OpenAI SDK compatibility layer works with every Claude model. On the Claude API, the feature is offered through the Messages API, where its status is Available for all models. Put a Claude model name in `model`:

```python
import os
from openai import OpenAI

client = OpenAI(
    api_key=os.environ.get("ANTHROPIC_API_KEY"),
    base_url="https://api.anthropic.com/v1/",
)

response = client.chat.completions.create(
    model="claude-haiku-5-5",
    messages=[{"role": "user", "content": "Who are you?"}],
)
```

The layer is mainly intended for testing and comparing models, and it is not considered a production-ready solution for most use cases.